**Two probe locations in one EFS bucket**

Test objects can appear in two areas of a customer's Amazon S3 bucket set up for Enterprise Frontier Safeguards (EFS). The Terraform setup file assigns each area to a different IAM role with different rules.

*Under `verify/*` and `safeguards-data/verify/*`.* The verify role, used by "Test setup" and later checks, owns these probes. `ProbeUnderVerifyPrefix` allows a full round trip of `s3:PutObject`, `s3:GetObject`, `s3:GetObjectVersion`, `s3:DeleteObject` and `s3:DeleteObjectVersion`, and `ListVerifyVersions` lists the versions. The write has no encryption-header condition. The role also reads the bucket configuration, and its `kms:GenerateDataKey` and `kms:Decrypt` calls must come through S3.

*Under `transcripts/test-setup/*`.* This probe belongs to the transcripts role, in a session with source identity `anthropic-efs-transcripts-check`. The session writes, lists and removes the probe but cannot read it back, since the transcripts policy contains no `s3:GetObject`. The write must request `aws:kms` encryption and name the bucket's key by full ARN, as every put by the transcripts and review roles must. Real transcript writes use `anthropic-efs-transcripts`, and permanent deletion across `transcripts/*` uses `anthropic-efs-transcripts-removal`.

The verify policy also has five statements for calls that Anthropic did not make when the file was written. They are granted so that a later use needs no update:

- `ReadInventoryManifests`, limited to `manifest.json` and `manifest.checksum` files under `inventory/` and `safeguards-data/inventory/`
- `ListInventoryReports`
- `ReadBucketTags`
- `ReadIntelligentTieringConfiguration`
- `DescribeBucketKey`, which allows `kms:DescribeKey` without a `kms:ViaService` condition